**Our stack is a mix: App Engine for the web tier, Compute Engine VMs for batch jobs, and some GKE. Which of those can use Google identity tokens to reach the Claude API?**

All three can, with one condition on GKE. The deciding factor for Claude API Workload Identity Federation is access to the instance metadata server: any Google Cloud compute environment that can reach it can request a Google-signed identity token for the service account attached to it. That group includes App Engine, Compute Engine (GCE), Cloud Run, Cloud Functions, and Google Kubernetes Engine (GKE) with Workload Identity. So your App Engine and GCE workloads qualify once a user-managed service account is attached, while the GKE cluster needs GKE Workload Identity enabled to receive Google-signed tokens.